Hana runs a small language school and hired a contractor to build her online classroom with the Zoom Video SDK UI Toolkit. She would like students to see subtitles during lessons and to save each session for review. The contractor reports that neither works on her account, and she wonders whether something was built wrong.

It may not be a bug. According to the Video SDK licensing reference in the Zoom Plugin for Claude, a partner-built plugin in Anthropic's knowledge-work-plugins repository, some UI Toolkit features require paid add-ons. The examples it names are recording, phone and captions, followed by "etc.", so the list is not complete. Both of Hana's features appear among those examples. The reference treats add-ons as one of the questions to ask when a feature fails, alongside whether the account is enabled for Video SDK and which plan or entitlements it has.